**Q: Why did Anthropic give defenders Mythos 5's results instead of simply opening up the model?**

Because of where Anthropic locates the danger. In its August 21, 2026 announcement on widening access to Claude Mythos 5, Anthropic argued that the riskiest behavior occurs when a user has direct access to a model, since a malicious actor can then try to steer it toward harmful uses. When users can only receive specific outputs, such as a patch for a vulnerability or a security alert, Anthropic says that risk is much lower. The changes it announced that day were designed around this distinction: users get greater access to defensive results, while guardrails stay in place around direct access to the model.